A workload of 10 million input tokens and 1 million output tokens comes to $60 USD on Claude Opus 5.5, at $4 and $20 per million. The same token counts come to $120 USD at rates of $8 per million input tokens and $40 per million output tokens, which are the prices of Claude Fable 5.2. Tokens read from the prompt cache cost $0.20 USD per million on each of these two models.